**Seeing `error_during_execution` after stopping a response (Agent SDK)**

A result subtype of `error_during_execution` is expected when your application stops Claude mid-response in a Claude Agent SDK streaming-input session, in either TypeScript or Python. The subtype is the result message field that reports how a response ended. The session survives: a follow-up such as "In one sentence, what is a prime number?" gets its own answer and can finish with `success`. If the stopped response is the last one, the TypeScript loop over `query()` yields the result and then throws. The method that causes this ending is `interrupt()`.